An engineering manager is planning next quarter and has blocked out several weeks to wire in and test a new model. A colleague asks whether adoption always takes that long.

It did not for Anything, a startup whose agent builds software for non-technical users. Anthropic's case study reports that Anything's team had Claude integrated in a day, using the Claude Agent SDK, a collection of tools that helps developers build agents on top of Claude Code.

Testing was also shorter than usual. Anything would typically budget weeks of testing and iteration for a new model. According to the case study, Claude Opus 4.6's performance was strong enough from the start that the team did not need those weeks. This is one company's experience with Opus 4.6 in its own product.